Which web tool belongs in a used-car shopping helper? Its developer has two screens to power. On the first, a shopper types a make and model and asks whether owners report common problems. On the second, the shopper submits the address of one dealer listing and wants it summarized.

Claude Platform offers a tool for each, and the deciding question is whether a URL is already in hand. The first screen has only a question, so it calls for the web search tool, which searches the web and cites its results. The second begins with an address, so it calls for the web fetch tool, which reads content from specific URLs into Claude's context.

Their domain filters differ too. A subpath entry such as `example.com/blog` works for web search, but an entry with a path never matches a web fetch URL.